# Troubleshooting: List Bundles for Claude Tag fails or looks incomplete

This entry covers `GET /v1/organizations/claude_tag/bundles`, the beta Claude API method that lists an organization's Claude Tag Bundles.

**Start from a known request.** Run the plain call below, so that a problem in your own client can be told apart from an error that the API returns. The key goes in the `Authorization` header as a Bearer token.

```bash
curl https://api.anthropic.com/v1/organizations/claude_tag/bundles \
    -H 'anthropic-version: 2026-10-21' \
    -H 'anthropic-beta: experimental-claude-tag-2026-10-21' \
    -H "Authorization: Bearer $ANTHROPIC_API_KEY"
```

**Symptom: HTTP 403.** The status alone does not identify the error, because all four errors specific to this method share it. Open the response body and read `error.details.error_code`. The method-specific values are:

- `api_key_scope_missing`
- `claude_tag_writes_not_enabled`
- `compliance_configuration_restricted`
- `organization_level_scoped_api_key_required`

**Symptom: an error that matches none of the four codes.** Those codes are not the full set of possible failures. Like any method of the Claude API, List Bundles can also return the general HTTP errors.

**Symptom: the call succeeds but a Bundle is absent.** Check who manages that Bundle. One that Claude Tag manages for itself is left out of the list, and this is the method's defined behavior.

**Symptom: a recently edited Bundle is not at the top.** The list is sorted newest first by `created_at`, the creation timestamp. Position therefore reflects when a Bundle was created, and an older Bundle may sit on a later page.